**Ten or more specialized Claude models: a customer's forecast**

Ten or more different specialized Claude models at big banks and large companies, within a year: that was the forecast one Anthropic customer offered in a Claude Platform case study. It was a prediction rather than a measured outcome, worded as "In a year, big banks and large companies will have 10+ different specialized Claude models." The speaker was Tabnine's VP of Ecosystem, Brandon Jung.